**A new connection doesn't show up in an existing Claude Tag thread**

Suppose an admin connects a Google Cloud identity in Claude Tag's **Federated agent access**, then tests it in a thread opened earlier, and Claude doesn't use it. Threads that began before a federated connection was added receive no notice of it, so the test belongs in a fresh thread. To keep working in the older thread, there are two options: name the service when asking Claude, or send this command in that thread:

```
@Claude !restart
```